**How to set up a project in Claude**

A project is a workspace in Claude with its own chats, instructions and knowledge base. Setup takes a few minutes.

**Create it**

1. Hover over the left sidebar and click "Projects," or go straight to the projects page.
2. Click "+ New Project" in the upper right corner.
3. Enter a descriptive name, such as "Q4 Marketing Campaign."
4. Add a brief description of the work.
5. Choose visibility. Keep the project private or, if you are a Claude for Work user (Team or Enterprise plan), share it with your organization.

The description is for people. It helps you and your teammates understand the purpose of the project, but Claude does not see it directly. Anything meant to shape Claude's behavior goes in the instructions.

**Add instructions**

Click "Add" or "+" next to "Instructions," write your guidance, and click "Save instructions." The saved text applies to every chat in the project and works alongside any user preferences you have set.

**Fill the knowledge base**

Look on the right side of the project's main page, under "Context" or "Files," and click "Add" or "+" there. Accepted file types include PDF, DOCX, CSV, TXT, HTML and more. Useful uploads are brand guidelines, style guides, templates, research reports, requirements docs, examples of work for Claude to emulate, and technical specifications.

**If you learned on an earlier layout**

Two things have changed. You now pin a project instead of starring it. The "Use style" menu has been deprecated, and Skills now do that job.